The ChEMBL connector in Claude supports competitive intelligence and drug repurposing, a use case about analyzing therapeutic landscapes and identifying repositioning opportunities. A sample prompt is "What are all the approved drugs for treating hypertension? Show their mechanisms of action". A second is "Find the mechanism of action for pembrolizumab and identify all other compounds targeting the same protein". The connector draws on EMBL-EBI's ChEMBL drug discovery database.